**Q: Can the Streaming Skills Plugin's skill creator only make skills about Confluent Cloud? I assumed so, but I'd like one for WarpStream.**

That assumption is mistaken, and WarpStream is covered. The `confluent-skill-creator` skill creates Confluent-specific skills for external users, and its marketplace listing says to use it when someone wants to create, build or author a new skill. The technologies it names include Confluent Cloud, Confluent Platform, Apache Kafka and WarpStream. A request to author a WarpStream skill matches that description directly, as would a request for a skill about Apache Kafka or Confluent Platform.